**How to create, list or batch delete channels in Zoom Team Chat**

Creating a channel through the Zoom Team Chat API uses the operation `createChannel`, sent as a POST. Listing a user's channels uses `getChannels`, a GET. Deleting channels in a batch uses `batchDeleteChannelsAccountLevel`, a DELETE that belongs to the account-level tag (endpoint group). As the Team Chat reference of the Zoom plugin in anthropics/knowledge-work-plugins shows, the three differ in HTTP method and share a single path:

```
/chat/users/{userId}/channels
```